"A reader who verifies everything verifies nothing" is the reasoning given for labeling citations by origin, so that the real verification work stands out. Under that approach a user's own citation stays marked `[user provided]`, a web result stays `[web search — verify]`, and anything a research tool returned carries `[Westlaw]`, `[EUR-Lex]`, `[regulator site]` or the name of the MCP tool. Removing or merging these tags is forbidden. The rule is written into the `reg-gap-analysis` skill, which ships in the AI Governance plugin of claude-for-legal, Anthropic's GitHub repository.